# Decision guide: which control fits an interactive Claude Code session?

**You want to read Claude's reasoning.** Set `showThinkingSummaries` to `true` in any settings file. Pressing `Ctrl+O` to expand extended thinking in an interactive session then shows the full summaries. At the default of `false`, or with the key unset, you get a collapsed stub because the Anthropic API redacts the thinking blocks.

```json
{
  "showThinkingSummaries": true
}
```

**You want to spend less on thinking.** Leaving summaries hidden is the wrong tool, since redaction alters the display and not what the model generates. Reduce the thinking budget, or disable thinking.

**You want a say when a safety classifier flags a message.** Open `/config`, find **Switch models when a message is flagged**, and pick **Ask each time** rather than **Switch automatically**. The underlying key is `switchModelsOnFlag`, allowed in any settings file. If you never set it, Claude Code switches to the fallback model automatically, though an interactive session may ask first. Note that `false` makes a flagged request end as an error wherever no dialog can appear, as in a `-p` run.

**You want Claude to plan workflows unprompted, for today only.** That mode is ultracode, which needs dynamic workflows enabled and a model that supports `xhigh` effort. Run `/effort ultracode` for the current session, or start with `--effort ultracode`, which enables it for one session at `xhigh` effort.

**You want ultracode to persist.** Edit the `ultracode` key by hand, because Claude Code only reads it and never writes it. Once it is `true`, `/effort ultracode off` (v2.1.284 or later) suspends it for one session.